**The cap that vanished**

Daniel runs operations at a small logistics firm. On Monday he notices that the organization-wide ceiling on Claude Platform spending is gone, and nobody on the team remembers touching it.

Anthropic's Compliance API keeps an activity feed at `GET /v1/compliance/activities`, and the activity `platform_spend_limit_deleted` records that an org-level spend limit was removed. Daniel filters by that type:

```
GET /v1/compliance/activities?activity_types[]=platform_spend_limit_deleted
```

Each result has an `actor`, and it can include `created_at`, `request_source` (`"console"`, `"admin_api"` or `"unspecified"`), the UUID in `spend_limit_id`, and the tagged ID in `tagged_spend_limit_id`. A page can hold fewer than `limit` activities while `has_more` is `true`, so he keeps paging until `has_more` is `false`. The `activity_types[]` filter cannot be combined with `exclude_activity_types[]`.